Two roommates argued over dinner about a hypothetical. One insisted that if police told Anthropic a situation was urgent, the company would hand over a Claude user's information immediately. The other doubted that urgency alone was enough.

The skeptic was closer to the truth. Anthropic normally requires valid legal process, like a validly issued subpoena or warrant, before disclosing customer or end-user information to a government. Its emergency exception has two parts, and Anthropic must believe both. First, there is an emergency that may result in imminent physical harm or death. Second, providing the information without delay may avert that emergency. The judgment is Anthropic's belief, not merely a requester's label of "urgent." A serious matter where the information would not help prevent the harm, or an urgent matter with no risk of imminent physical harm or death, does not fit the exception as Anthropic states it.